**I don't write much code, but I follow the Model Context Protocol closely. Are there plans for a guide to non-code contributions, or some regular update on how the community is doing?**

Both are planned. The MCP Governance Working Group's charter lists a "Ways to contribute beyond code" page as one of its work items. It also lists a "State of MCP Community" item, which covers setting a publishing cadence and putting out the first post. The two items share a target date of 2027-05-31, the latest among the group's six active work items. Each has the status Planning, and neither has a named champion in the charter: that field reads TBD, meaning still to be determined.